**My memory handler returns file lines like `1: Hello World`. Is that the layout Anthropic recommends for Claude?**

Close, but the recommended layout for a memory tool `view` of a file differs in a few details. Start with the header "Here's the content of {path} with line numbers:". Then prefix each line with its number, right-aligned and padded with spaces to a width of 6 characters, followed by a tab instead of your colon. The first line is line 1.

```text
Here's the content of /memories/todo.txt with line numbers:
     1	Draft the release notes
     2	Email the design team
   100	Archive old tickets
```

Claude reads whatever text the `tool_result` holds, so your version is permitted if your application needs it. A file over 999,999 lines should return an error instead of content.